An input file that shows up in a Claude Managed Agents (beta) session at `/mnt/session/uploads/<file_id>` was attached with no location specified, since that path is the default. To pick a readable name or a nested folder, a developer adds the optional `mount_path` field to the `file` resource and gives it an absolute path. Folders need no setup, because missing parent directories get created automatically:

```json
{ "type": "file", "file_id": "<file_id>", "mount_path": "/reports/q1.csv" }
```

This file ends up at `/mnt/session/uploads/reports/q1.csv`.